**Claude Code won't start after signing in to the organization**

A developer signs in to their organization, and Claude Code in the terminal then fails to start, while a colleague whose computer sets its own provider can still launch it. This is the expected behavior when the organization's gateway or Amazon Bedrock proxy connection signs in with the `broker` flow, meaning the OS identity broker for Microsoft Entra, which Claude Code can't use. The gateway or proxy stays unavailable to Claude Code for as long as the administrator leaves **Allow Claude Code to sign in with the browser instead of the Entra broker** turned off.